**Quick reference: from task to entry point in the Anthropic C# SDK**

Each row starts from a job a developer needs done and gives the place on the `AnthropicClient` instance where it begins.

| Task | Entry point | Condition |
|---|---|---|
| See which models exist | `client.Models.List()` | Returns a page; iterate `Paginate()` |
| Look up one known model | `client.Models.Retrieve(...)` | Takes the model ID |
| Generate up to 128k tokens | `client.Messages` | `MaxTokens = 128000`, streaming path |
| Have a refusal served by another model | `client.Beta.Messages` | Beta; `Fallbacks` plus `Betas` |
| Use Managed Agents | `client.Beta.Agents`, `client.Beta.Sessions`, `client.Beta.Environments` | Beta |

**Models.** `List()` is awaited once to get the page, and `await foreach` then walks the result of `Paginate()`. With an ID in hand, `Retrieve` fetches that model alone.

```csharp
var page = await client.Models.List();
await foreach (var m in page.Paginate()) { Console.WriteLine(m.ID); }
var one = await client.Models.Retrieve("claude-opus-5-6");
```

**Long output.** The token limit and streaming go together, so a request with `MaxTokens = 128000` is sent as a streamed request.

**Server-side refusal fallback.** A refusal is a response in which the model declines, and a fallback passes that request to a different model. The `Fallbacks` property is set on the beta messages call alongside `Betas = ["server-side-fallback-2026-07-01"]`. The feature is documented for the Claude API and for Claude Models on Google Cloud (Anthropic managed), and for no other platform.

**Managed Agents.** The C# SDK supports this beta product. Agents, sessions and environments each have a member under `client.Beta`, and related namespaces sit beside them.